# Design note: handling responses from Create Federation Rule

An internal tool provisions federation rules, the Claude API objects that let external OIDC identities obtain OAuth access tokens acting as a service account. It calls `POST /v1/organizations/federation_rules` and has to handle three kinds of outcome.

**Success.** HTTP 200 carries the rule. The tool confirms that `type` equals `"federation_rule"` and stores the `id`, for example `fdrl_01SDCCSbTxrXDpWc1phhtcfK`. That ID is needed later for adding workspaces through the `/federation_rules/{federation_rule_id}/workspaces` sub-resource.

The tool's record type mirrors every field of the response:

- Configuration: `name`, `description`, `issuer_id`, `match`, `oauth_scope`, `target`, `token_lifetime_seconds` and `attributes`.
- Workspace enablement: `applies_to_all_workspaces`, `workspace_ids` and the legacy `workspace_id`.
- Identification: `id`, `type` and `issuer_name`.
- Audit trail: `created_at`, `created_by_actor_id`, `updated_at`, `updated_by_actor_id`, `archived_at` and `archived_by_actor_id`.

Several of these may be null, including `description`, `issuer_name`, `workspace_id`, `archived_at` and the three actor IDs, so the record type allows for that.

**An endpoint-specific error.** The parser reads the path `error.details.error_code` in the response body, which is where such codes are placed. This endpoint lists one, `sandbox_egress_restricted`, paired with HTTP status 403. The tool logs the code together with the status.

**Any other failure.** The general HTTP errors of the Claude API can come back from this endpoint as from any other method, so the handler keeps a fallback branch for responses that do not carry the listed code. The endpoint also uses 400 for an invalid issuer or service account reference and 409 for a duplicate `name`, and the tool shows a separate message for each.